The DeepIP connector for Claude includes examination guidelines and manuals from intellectual property offices among the sources it can search and retrieve. Its listing in the Claude marketplace names three: the MPEP, the EPO Guidelines and UKIPO. These sit beside the patent, prior-art and case-law sources that DeepIP, an AI patent intelligence platform, makes available to Claude.